**I turned off the shell. Can memory files still be modified locally?**

Yes, if the agent has another way to write to disk. In a Claude Managed Agents self-hosted environment (beta), a custom tool or MCP server that you serve from the sandbox can change downloaded memory files just as a shell command can. To have the local copy remain as downloaded, withhold every custom tool and MCP server that writes to the sandbox's filesystem, and keep `bash` disabled for that agent as well. These two restrictions together complete what attaching the store with `access: "read_only"` begins.